An online bakery's backend labels its operations with dots and spaces, such as `orders.get status`. The developer wants a Claude agent to look up cake orders and plans to reuse those labels as tool names.

In Claude Managed Agents (beta), a custom tool is one that the developer's own code runs, and its `name` follows a fixed format. It contains only letters, digits, underscores, and hyphens, runs from 1 to 128 characters, and is unique within the agent. The dot and the space both fall outside that set, so the label needs renaming. A valid declaration for the agent's `tools` array:

```json
{
  "type": "custom",
  "name": "get_order_status",
  "description": "Look up a cake order by order ID.",
  "input_schema": {
    "type": "object",
    "properties": {
      "order_id": { "type": "string", "description": "The order ID" }
    },
    "required": ["order_id"]
  }
}
```

When a self-hosted sandbox worker serves the tool, it registers the implementation under this same name.